**Browsing in unified Claude: the built-in browser and Claude in Chrome**

The browser built into Claude Desktop and Claude in Chrome, which works through your own Chrome browser, are the two ways Claude browses the web in the unified Claude experience. With either, Claude can open sites, read pages, click, and fill in forms. The built-in browser is reachable only while Claude Desktop is open. Unified Claude joins chat and Claude Cowork in one conversation and is available on Pro, Max, and Ultra plans, and on Team and Enterprise plans where **Chat and Cowork unified** is turned on.